**What's actually inside `periods.json`, and how does `figures-short-page.csv` relate to it?**

Both are outputs of `pulse_compute.py`, the compute engine in the morning-plant-pulse skill of Anthropic's Claude for Manufacturing plugin. For every production day, `periods.json` holds three roll-ups: a Day roll-up, a Week roll-up running Monday to Sunday, and a Month-to-date roll-up, along with the partial marking. The companion file, `figures-short-page.csv`, holds every value in those roll-ups. The engine writes the pair for the short Operations page, and the script `render_short.py` reads them; the full page does not need either one.